After registering an AnnData object for an scVI model, a researcher may want to confirm what was actually registered before going further. Anthropic's Bio-Research plugin (repository anthropics/knowledge-work-plugins) covers this in its scvi-tools skill: the data preparation reference says to pass the object to the `view_anndata_setup` method of the `scvi.model.SCVI` class.

```python
import scvi

scvi.model.SCVI.view_anndata_setup(adata)
```

Here `adata` is the AnnData object that holds the counts and the cell and gene metadata.